**Limiting the tools a scheduled run can use**

A newly created Claude Code cloud scheduled task starts with every connector you currently have connected, meaning each claude.ai MCP integration on your account. To narrow what Claude can reach while the task runs, drop the connectors it has no use for. Additional ones can be attached in the dialog used to create or edit the task. The page claude.ai/customize/connectors is another place to manage or add them, and in the Claude Code CLI the command is `/schedule update`. This research preview feature was formerly called routines.